**Writing our on-call runbook. What are the steps when adding a scope to a customer's connection ends in a 5xx at the code exchange?**

For Linked billing, the Claude Platform beta that bills Claude API requests to a customer's linked Claude organization, recovery has two steps:

1. Send the customer through approval once more, requesting the new scopes, for example `billing:attribution offline_access`.
2. If the code exchange for that approval returns `invalid_grant`, unlink the customer and have them link again.

Note the impact in the runbook as well. The failed exchange might have ended the earlier connection, and requests billed to that customer are refused until a new exchange succeeds. Approval needs a person with the Admin or Billing role in the customer's organization.